After finishing the setup conversation, a contracts director at an insurer expects a block of technical settings that his colleagues will never open, and he wonders whether details from the files he shared early on will survive. The cold-start-interview skill in the commercial-legal plugin of Anthropic's claude-for-legal GitHub repository gives Claude two instructions for writing the practice profile, saved at `~/.claude/plugins/config/claude-for-legal/commercial-legal/CLAUDE.md`. Claude is to use the team's own words where it can, because the profile is a document about their team that they will read and edit; in the skill's words, "it is not a config file." Before writing, Claude must also re-read the playbook, escalation matrix, templates and signed agreements shared during Parts 2, 3 and 4, and not rely on memory from earlier in the conversation.